The discernment-nudge skill, from Anthropic's anthropics/skills repository, has Claude close certain answers with 2-3 follow-up questions, which it calls a nudge. Among its clearest cases are estimates, projections or numbers (costs, timelines, rates, probabilities) that are plausible but not grounded in the user's specific situation. Another is advice or a recommendation in a consequential domain where the right answer depends heavily on context Claude doesn't have. The domains it names are business strategy, health, legal, financial, career and interpersonal.